Prompts and responses can be delivered in readable form to a company's bucket under Enterprise Frontier Safeguards (EFS) on Claude Platform; those copies are called Transcripts. The bucket's ability to take them matters for more than reading. Whether the company receives Safety Cases for requests with a user profile ID depends on having a bucket that accepts both kinds of item, Transcripts and Safety Cases.